A single script registered for the Claude Code `Setup` hook event can tell an initialization run from a maintenance run by reading the JSON it gets on stdin. Besides the common input fields, that JSON carries one field with two possible values, `"init"` and `"maintenance"`. The field is called `trigger`, and the relevant part of a maintenance payload (other fields omitted) is:

```json
{
  "hook_event_name": "Setup",
  "trigger": "maintenance"
}
```